**Q: What if the list of regulations in the config is incomplete? Say it only has GDPR and CCPA, but the scanned files mention health or student data. Would the monitor notice?**

The policy-monitor skill in Anthropic's claude-for-legal privacy-legal plugin covers this case. If `## Regulatory footprint` says "GDPR / CCPA" but the scan surfaces PHI (protected health information), NPI (nonpublic personal information) or student data, Claude is told to raise the footprint-versus-practice mismatch before proceeding. The prompt it uses reads: "Your footprint doesn't list [GLBA / HIPAA / FERPA / COPPA] but this sweep is looking at outputs that involve [category]. Should this regime be added to the footprint, and is there a sectoral notice to diff against?"